Sana shares a robotics repository with five colleagues. She wants Claude Code to know her own habits for this project, such as which test rig she likes to try first. So far she has edited the shared `CLAUDE.md` and reverted the change before each commit.

`CLAUDE.local.md` is the file for this. It sits in the project root, holds private preferences for that project, and Claude Code loads it alongside `CLAUDE.md`, so Sana gets the team's instructions and her own together.

Two steps are hers to do by hand. She creates the file manually, and she adds it to `.gitignore`:

```
CLAUDE.local.md
```

Preferences that should apply in every project on her machine belong in `~/.claude/CLAUDE.md` instead.